An edit to a body field of `anthropic.MessageNewParams` can have no effect on the request that the Claude API receives. In the Anthropic Go SDK this happens when raw JSON has been attached to the struct, since the attached JSON replaces the body fields at send time. The call responsible is `param.SetJSON` (SDK v1.20.0 or later); after it, the struct marshals to the stored bytes, held in `b` here.

```go
var params anthropic.MessageNewParams
param.SetJSON(b, &params)

// params now marshals to the stored JSON, not to its fields
b2, _ := json.Marshal(params)
```